A creative professional who wants to analyze how a piece of work gets produced can ask two questions: what does it cost at baseline to make, and how does technology act on those costs? Claude Academy's course AI Fluency for Creative Work names the first question Production Constraints and the second Technological Complexity. Together these two components form what the course calls the Production Lens.